Knowing that a Claude API conversation was edited is less useful than knowing where. On preserved-thinking models such as Sonnet 5.5+, where replayed reasoning must match the history that produced it, the cause might be a timestamp appended to the system prompt, today's date added to a tool description, a stripped reminder block, or deleted messages. For each mismatch between consecutive captured requests, `prefix_diff.py` pinpoints the location and the first differing character in what is called its attribution line. Two examples:

```text
system[0] changed at char 53: "... Be concise." -> "... Be concise. Current time: 2026-09-02T15:04:05Z."
messages[1..2] removed (assistant, user)
```